**Self-test: the usage endpoint of the legacy Usage and Cost API**

The exercises below concern `/v1/organizations/usage_report/messages`, which is supported for Claude Console organizations. The Usage and Cost Analytics API (beta) is the recommended API for new integrations.

**1. Write a cURL request for daily usage from January 8 to January 15, 2025.**

```bash
curl "https://api.anthropic.com/v1/organizations/usage_report/messages?starting_at=2025-01-08T00:00:00Z&ending_at=2025-01-15T00:00:00Z&bucket_width=1d" \
  -H "anthropic-version: 2026-10-21" \
  -H "x-api-key: $ANTHROPIC_ADMIN_KEY"
```

The dates go in `starting_at` and `ending_at`, and `x-api-key` carries the Admin API key. A workspace key would not work in its place.

**2. A colleague says the endpoint reports only input and output totals. Correct the claim.**
It measures four kinds of tokens: uncached input, cached input, cache creation, and output. Usage of server-side tools, web search for instance, is tracked as well.

**3. The request from exercise 1 becomes part of a product integration. Which header should be added, and why?**
Add a User-Agent header in the style of `User-Agent: YourApp/1.0.0 (https://yourapp.com)`. Anthropic uses it to understand usage patterns.

**4. After grouping by `inference_geo`, the data residency dimension, some usage is labeled `"not_available"`. What does the label mean?**
It marks usage from models that don't support the `inference_geo` request parameter. Those are the models released before February 2026, prior to Claude Opus 4.6 and Claude Sonnet 4.6.

**5. Which filter isolates the usage from exercise 4?**
Append `inference_geos[]=not_available` to the query string, and the report targets those earlier models.

**6. Can a Claude Enterprise organization run these requests?**
No. It uses an Analytics API key with the Usage and Cost Analytics API.